**Covering a trial request out of your own budget**

Say your product gives a linked customer a few free Claude API calls. With Linked billing (Claude Platform OAuth, beta), keep naming their user profile in the `anthropic-user-profile-id` header so the usage counts there, and change only who pays. This fails with `linked_billing_required` if Anthropic has limited your organization to billing customers. Otherwise, either send no `billing_policy` at all, in which case the `user-profiles-billing-2026-10-01` beta header may be skipped, or include that header and set this body field:

```python
billing_policy={"type": "billing_policy", "bill_to": "self"}
```